# The life of a raw screen-share subscription in the Zoom Video SDK

The Zoom plugin in anthropics/knowledge-work-plugins includes a Windows example of receiving a shared screen as raw frames through the Zoom Video SDK. Its handling falls into these stages.

**A share begins or resumes.** The SDK calls `onUserShareStatusChanged` with an `IZoomVideoSDKShareAction*`, the object representing that share stream. The app reads `pShareAction->getShareStatus()` and subscribes when the status is `ZoomVideoSDKShareStatus_Start` or `ZoomVideoSDKShareStatus_Resume`.

```cpp
if (!pShareAction) return;

ZoomVideoSDKShareStatus status = pShareAction->getShareStatus();

if (status == ZoomVideoSDKShareStatus_Start || 
    status == ZoomVideoSDKShareStatus_Resume) 
{
    SubscribeToShareRawData(pShareAction);
}
else if (status == ZoomVideoSDKShareStatus_Stop) 
{
    UnsubscribeFromShareRawData(pShareAction);
}
```

**The pipe is fetched.** Inside `SubscribeToShareRawData`, the raw data pipe (`IZoomVideoSDKRawDataPipe*`) comes from that same share action through `pShareAction->getSharePipe()`. A null pipe ends the attempt with no subscription.

**The stream runs.** The subscribed delegate, an `IZoomVideoSDKRawDataPipeDelegate` subclass, hears about the stream through `onRawDataStatusChanged(RawDataStatus status)`, where `RawData_On` signals that share raw data has started and `RawData_Off` that it has stopped. Frames reach `onRawDataFrameReceived` as `YUVRawDataI420*` pointers. Null pointers are skipped with an early return, and a valid frame reports its dimensions through `GetStreamWidth()` and `GetStreamHeight()`.

**The share stops.** On `ZoomVideoSDKShareStatus_Stop`, `UnsubscribeFromShareRawData` looks up the delegate in the app's map `shareDataDelegates_`, asks the share action for its pipe again and calls `unSubscribe` if the pipe is not null. It then deletes the delegate and erases the map entry.

```cpp
IZoomVideoSDKRawDataPipe* sharePipe = pShareAction->getSharePipe();
if (sharePipe) {
    sharePipe->unSubscribe(it->second);
}

delete it->second;
shareDataDelegates_.erase(it);
```

In this snippet, `it` is the map iterator for the share action and `it->second` is its delegate.